**`role: "system"` messages belong in storage, not always in the request**

A `role: "system"` message is accepted by select Claude models only; Claude Opus 4.7 is one that answers it with a 400 error. Never delete such messages from your stored history. Instead, let the code that chooses the model, such as your router, assemble each request. For a model that doesn't accept them, that code omits the messages and relocates any instructions or tool changes the model needs into that request's top-level system prompt and tools.